**Decision guide: adopting Claude for Financial Advisors**

Four questions help an advisory firm decide how to adopt Claude for Financial Advisors, Anthropic's plugin for advisory practices.

**Which plan fits?** The plugin works on paid Claude plans. A Registered Investment Advisor (RIA) is pointed toward Enterprise: Anthropic recommends it as the only plan that includes audit logs and compliance controls for a regulated firm.

**Are the firm's systems covered?** Compare the firm's tools with the connector list. For custodian, portfolio, planning and CRM systems, that list is Addepar, BlackRock, Charles Schwab, Envestnet, iCapital, Orion, SS&C Black Diamond, Vanguard, Wealthbox, Wealth.com and Zocks. Microsoft 365, Salesforce, Docusign and Box work with it as well. When a custodian or CRM is missing, the firm can let Anthropic know. Anthropic says its connector directory keeps growing and that it wants to hear which platforms matter most.

**Does IT have to be involved?** Anthropic says it does not. The user installs the plugin in Claude and begins with the prompt "Onboard me to Claude for Financial Advisors". A guided setup follows and walks through connecting tools, and the choice of which tools to connect belongs to the user.

**Should the work happen in Claude or Claude Cowork?** According to Anthropic, users don't have to choose, because Claude Cowork is now just Claude. The update is rolling out to Pro and Max plans, and more are to follow. Users on a different plan will be walked through the update in the product.